A retailer is switching its desktop Claude users from the Google-managed service to the one Anthropic runs. Jonas notices that several setting names look identical in both, and he's tempted to change one line of the old configuration and ship it.

The overlap is real. In Claude Desktop on 3P (19.9903.0 or later), Claude Models on Google Cloud (Anthropic managed) uses three keys whose names are shared with Google Cloud's Agent Platform (formerly Vertex AI): `inferenceVertexOAuthClientId`, `inferenceVertexOAuthClientSecret` and `inferenceVertexCredentialsFile`.

Even so, a move from Agent Platform calls for a new configuration that uses Claude API model IDs, such as `claude-sonnet-5-5`. Jonas starts fresh with `inferenceProvider` set to `anthropicGoogleCloud`. If he picks in-app Google sign-in (19.28495.1 or later), he also creates a new OAuth client, so that Claude Desktop doesn't reuse an earlier sign-in with broader access.